The official Claude Code plugin marketplace is hosted on GitHub. Installing a plugin from it, for example a code intelligence plugin that connects Claude to a language server, therefore requires network access to GitHub. When you are on a restricted network, add the marketplace from an internal Git host or from a local path instead.